**Good news, I think: I fired off some test requests to our EFS workspace and files showed up in Cloud Storage. Does that prove cases and transcripts are being delivered too?**

It doesn't. With Enterprise Frontier Safeguards (EFS, in beta) on Claude Models on Google Cloud (Anthropic managed), the objects that reach your Google Cloud Storage bucket after test requests are Sealed Safety Data. Seeing them is no evidence that Transcripts or Safety Cases, the cases your team reviews under EFS, arrive. Those use a separate setting, **Safety Case and Transcript storage**. To check where they're set to go, select the workspace on the Claude Console's Workspaces page and confirm that **Cases, transcripts** under **Data retention** shows your bucket.